The team behind a film-subtitle polishing tool is adding a fast draft pass and a careful final pass. Someone asks whether prioritized handling on the Claude API works with whatever model they pick for each.

It works only with some. Service tiers, the legacy feature that includes Priority Tier for prioritized requests, are supported on the Claude API for select models:

- Claude Fable 5: `claude-fable-5`
- Claude Opus 4.8: `claude-opus-4-8`
- Claude Opus 4.7: `claude-opus-4-7`
- Claude Opus 4.6: `claude-opus-4-6`
- Claude Opus 4.5: `claude-opus-4-5-20251101`
- Claude Sonnet 4.6: `claude-sonnet-4-6`
- Claude Haiku 4.5: `claude-haiku-4-5-20251001`

Appearing on this list is not enough for priority handling. A Priority Tier commitment names a specific model version, so the team should check which one theirs covers, and new commitments are no longer sold. The feature is available through the Messages API and is not available for Managed Agents.